**Q: What's a backtest, and how is Claude helping Optiver with them?**

A backtest replays historical market data through a trading model to see how the model would have performed. These runs are memory-hungry.

At the trading firm Optiver, finding waste in them used to start with an engineer's hunch. Anthropic's case study describes the current approach: engineers set the goal, and Claude uses Optiver's internal profiling tools to measure, trace and fix the inefficiencies itself. In early results, backtests used 30% less memory, which lets more of them run on the same machines.